Priya runs the back end for a small delivery company. Her services live in containers spread across several machines, and she wants to look after them from a conversation with Claude instead of switching to a terminal each time.

The Kubernetes MCP Server, listed in the Claude plugin marketplace on claude.com, fits that goal. It is an MCP server that can connect to a Kubernetes cluster and manage it, and it does this through kubectl, the Kubernetes command-line tool. The listing describes it as an "MCP server for interacting with Kubernetes clusters via kubectl".

To get it, Priya opens the Kubernetes MCP Server listing and uses its "Add to Claude" link. Because the server works via kubectl, she needs kubectl installed and in her PATH, a valid kubeconfig file with contexts configured, and access to a cluster configured for kubectl.